# Spot the bug: a broken cURL call to Claude on Amazon Bedrock

The command below tries to reach `us.anthropic.claude-opus-5-6` through InvokeModel, one of the APIs on Amazon Bedrock's `bedrock-runtime` endpoint. It departs from the correct request in four places.

```bash
curl https://bedrock-runtime.ap-southeast-2.amazonaws.com/model/us.anthropic.claude-opus-5-6/invoke \
  -u "$AWS_ACCESS_KEY_ID:$AWS_SECRET_ACCESS_KEY" \
  -H "x-amz-security-token: $AWS_SESSION_TOKEN" \
  -H "content-type: application/json" \
  -H "anthropic-version: bedrock-2023-05-31" \
  -d '{"model": "us.anthropic.claude-opus-5-6", "max_tokens": 1024,
       "messages": [{"role": "user", "content": "Hello, world"}]}'
```

## Answers

1. **The region doesn't match the prefix.** A regional (CRIS) endpoint asks for two things: a regional prefix that the model takes, replacing `global.`, and a request sent to an AWS region that this prefix covers. A `us.` ID belongs with a region such as `us-west-2`.
2. **The signing option is absent.** The `-u` key pair works together with `--aws-sigv4 "aws:amz:us-west-2:bedrock"`. The session token and content type headers were already right.
3. **The API version is misplaced.** Raw cURL puts `bedrock-2023-05-31` in the body as `"anthropic_version"`. The `anthropic-version` header form is how the Anthropic Rust SDK sets it, where models numbered 4.6 or lower require it.
4. **The body names a model.** The ID lives in the URL path, so the body carries just `anthropic_version`, `max_tokens` and `messages`.

## Corrected request

```bash
curl https://bedrock-runtime.us-west-2.amazonaws.com/model/us.anthropic.claude-opus-5-6/invoke \
  --aws-sigv4 "aws:amz:us-west-2:bedrock" \
  -u "$AWS_ACCESS_KEY_ID:$AWS_SECRET_ACCESS_KEY" \
  -H "x-amz-security-token: $AWS_SESSION_TOKEN" \
  -H "content-type: application/json" \
  -d '{
    "anthropic_version": "bedrock-2023-05-31",
    "max_tokens": 1024,
    "messages": [{"role": "user", "content": "Hello, world"}]
  }'
```